Self-hosted Claude Managed Agents lets you call the Managed Agents API on a server of your own, and access to it comes by request. The request goes to your Anthropic account team. Someone who belongs to a Claude Console organization that already has access can sign in to the Claude Console at https://platform.claude.com and switch to that organization.